Wei built the itinerary generator for a hiking-tour operator and has been asked to put the company's own Google Cloud key behind it. Before starting, he wonders whether his login on the Anthropic side carries enough authority.

For customer-managed encryption keys (CMEK) with Google Cloud KMS, the answer turns on which product the company uses:

| Product | Role required |
|---|---|
| Claude Platform | Organization Admin |
| Claude Enterprise | Owner or Primary Owner |
| Claude Models on Google Cloud (Anthropic managed) | the `roles/claude.admin` IAM role |

The operator's generator runs on Claude Platform, so Wei needs to be an Organization Admin or to bring in a colleague who is. Had the company been on Claude Models on Google Cloud (Anthropic managed), the `roles/claude.admin` IAM role would take the place of Organization Admin.